**Client-side validation for Claude Tag hosts: what should fail early?**

*I'm building an admin form for Bundle domain entries. Test inputs include `localhost`, `*.com` and `*.example.com`. Which will the server turn down?*

The first two. The Claude Tag API, a beta for Claude Enterprise organizations, refuses a host name that has no dot, and `localhost` is such a name. It also refuses a wildcard placed over a top-level domain, which rules out `*.com`.

`*.example.com` is a valid form that matches every host under `example.com`. When you write the no-dot check, leave room for a lone `*`: it means every host and is accepted only in an allow entry that has no other host. Your form should also flag any host containing a scheme, port, or path, since a host can't have those.